A developer tuning a Claude-powered email triage tool has a fixed budget for experiments. His script adds each successful round's cost to a running total in a variable, and the total looks low after a night with many failed attempts.

The `/claude-api hillclimb` workflow, which improves a Claude app through repeated runs of a fixed eval, defines cumulative spend differently. It is `sum(cost_usd)` over every `vN/results.jsonl`, the per-case results file in each round's directory, plus the billed `usage` recorded on failed attempts in each variant's `errors.jsonl` sidecar file. Failed attempts count because failed spend is still spend. The figure is never kept as a maintained counter. To fix his tracking, he drops the variable and computes the total from the files: the `cost_usd` values from all rounds' results, then the billed usage from the error sidecars.